Each incident at Ramp has a Slack channel, and responders find a root cause analysis there from an agent they can interact with. Staff Software Engineer Austin Ray told Boris Cherny, for Anthropic's Office Hours series, that the agent had been in operation since late February or March. It is run for all incidents assigned to Ramp's engineers, from customer support tickets that need an engineer to system-level incidents; right after listing those, Ray noted that Ramp is "working on it." The agent, which runs on Claude Code, is named On-call Assistant.